**The 2,000-token threshold for official marketplace plugins**

At 2,000 always-on tokens and above, a plugin in Claude Code's official marketplace gets a visual flag before users install it. Always-on tokens are those an enabled plugin adds to each session even when unused. The flag is a highlight on the `Every turn:` line, found in the **Context cost** section of the details pane in `/plugin`. Plugins from your own marketplace lack that section entirely.